The Admin API reference lists both the Claude Code Analytics API and the Claude Enterprise Analytics API, yet the two are separate APIs. The first uses a Console Admin API key and the second uses an Analytics API key. An organization that has the Claude Platform as well as Claude Enterprise may provision one key of each type and query each API for the data it holds.